A developer writing a response viewer for a chess-coaching site finds entries in Claude's replies that are not the answer, and her renderer has no plan for them.

These hold Claude's reasoning, which a Messages API response carries in two kinds of block: thinking blocks and redacted thinking blocks, with summaries and signatures. By default the text of the thinking is left out. Setting `display` to `"summarized"` fills each thinking block with a readable summary at the same cost. In Python:

```python
response = client.messages.create(
    model="claude-opus-5-6",
    max_tokens=16000,
    thinking={"type": "adaptive", "display": "summarized"},
    messages=[{"role": "user", "content": "Should White trade queens when a pawn ahead?"}],
)

for block in response.content:
    match block.type:
        case "thinking":
            print(f"Thinking: {block.thinking}\n")
        case "text":
            print(f"Answer: {block.text}")
```

The viewer displays summaries and answers this way. When the conversation continues, the site sends back the whole response with its blocks unchanged, including empty ones.